**`/mcp` and project servers awaiting approval**

`/mcp` in Claude Code was improved in version 2.1.352 (December 17, 2026) to list more of a project's MCP (Model Context Protocol) servers. It began showing servers from the project's `.mcp.json` that are pending approval or were rejected, and it said what to do about each one.

```
/mcp
```